An administrator who has just saved a workspace's storage settings on Claude Platform on AWS can look for results in the bucket itself. After a few test requests free of sensitive data, new objects should land under the `safeguards-data/slab/` or `slab/` prefix, though only after the bucket selection has taken effect. The bucket to watch is the one picked for **Sealed Safety Data storage** (encrypted prompts, responses and model reasoning). This test belongs to the setup check, part 3 of configuring Enterprise Frontier Safeguards, which is in beta.